The measurement budget handed to `/claude-api latency-optimize`, say fifty dollars, covers the Claude API calls spent testing speed changes. It says nothing about how much each task may cost once the application runs with a change in place. That second figure is the cost limit per task, and in an unattended run it defaults to no extra cost. The default lifts only if the developer named a per-task limit or said they want speed at any price.